A developer of a floor-plan annotation tool learns that Claude adds filler pixels around images. Assuming margins on all sides, she subtracts an offset from every point Claude returns, and her room markers slide out of place.

No offset is needed with the Claude API. Padding goes only on the bottom and right edges, while the origin `(0, 0)` sits at the top-left corner. The origin therefore stays where it was, and a linear rescale on each axis maps a point back to the original plan. She divides by the resized dimensions, meaning the size after Claude's resize and before padding, then multiplies by the original dimensions. In Python:

```python
orig_x = x / resized_w * original_width
orig_y = y / resized_h * original_height
```

She also leaves padding to Claude instead of adding her own.